Latency in generative AI is response time: the delay that begins when a prompt is submitted and ends when the generated output is received. A lower figure means the model responds faster. Fast responses are crucial for chatbots, for real-time applications, and for interactive experiences, which is why latency matters to developers building those products on a large language model.